**Q: Do I still have to run Cell Ranger from the command line if I use the 10x Genomics extension in Claude?**

No. With the 10x Genomics extension in the Claude Desktop App, natural language prompts take the place of command-line tools and web interfaces for the main steps. You can ask Claude to upload your data, configure and launch Cell Ranger pipelines, monitor the status of an analysis, and download the results. For example, you might ask it to set up a Cell Ranger count analysis, check on its status later, and then ask for the results. A 10x Cloud Analysis account is required.